# What a project's cloud thread takes from a repository

In Claude Code Projects (public beta on Pro, Max, Ultra, Team, and Enterprise plans), a cloud thread is a cloud session that Claude starts for one task. It clones the project's repositories but honors only part of their Claude configuration.

## Loaded

Instructions come through. When the thread starts, it reads `CLAUDE.md`, `.claude/CLAUDE.md`, and `.claude/rules/` at the root of every project repository. Path-specific rules are the exception, since they don't load at the start.

Skills, agents, and commands under `.claude/` also load from every project repository, though some threads skip them. One such case is a thread that started before October 1, 2026. Another is a thread that started before December 8, 2026 when a repository name other than `.github` or `.permissions` begins with a dot. Asking Claude to start a new thread fixes both. Threads in a self-hosted environment skip them as well.

## Not loaded

| Repository setting | What to do instead |
| :- | :- |
| MCP servers in `.mcp.json` | Use the connectors on your claude.ai account |
| Permission rules in `.claude/settings.json` | Approve tool calls inside the thread, or run it as a Remote Control session |
| Hooks in `.claude/settings.json` | Run the thread as a Remote Control session |
| `env` in `.claude/settings.json` | Set the variable in the cloud environment so shell commands receive it |

A Remote Control session is a thread that Claude runs on your own machine. For permission rules it is one of two options, while for hooks it is the way to get them running.